**`ant` CLI 1.32.0 and the SDK minimums for secret-only workers**

`ant` CLI 1.32.0 is the lowest CLI version whose worker can run inside a self-hosted Claude Managed Agents (beta) sandbox using only the work item's secret, the per-session credential from Anthropic, with no environment key. Memory stores raise the CLI requirement, and each SDK has a floor of its own:

| Worker | Minimum version |
| --- | --- |
| `ant` CLI | 1.32.0 |
| `ant` CLI with memory stores | 1.33.0 |
| Python SDK | 1.5.0 |
| TypeScript SDK | 0.125.0 |
| Go SDK | 1.72.0 |